Every night, a release engineer named Owen runs a scripted job that calls Claude Code with nobody watching. Some mornings the job had ended with an error because the connection dropped halfway through Claude's answer, and he had to rerun it by hand.

Claude Code 2.1.246 improved this case. In non-interactive sessions, a response that is cut off mid-stream is now continued automatically instead of ending with an error. The release names three kinds of non-interactive session: runs with the `-p` flag, SDK sessions and cloud sessions. It also names three causes of the cut-off that it covers: a server error, a connection loss and a stall.

Owen's job uses `-p`, so with 2.1.246 a dropped connection in the middle of a response leads Claude Code to carry on with that response.